**Q: New to Claude here. If I bring in a GitHub repo, does it stick to one chat, or can several chats use it?**

That depends on where you add it. Claude's GitHub integration supports two destinations. The first is a single conversation, where you add the repository to that chat. The second is a project, which is a workspace in Claude where a group of chats share one set of background documents. In a project, you choose files and folders from the repository, and they become part of the project's knowledge. Go with a chat for a one-off question, and a project when multiple chats need the same code. One limit applies to projects: GitHub content can go only into a private project that you haven't shared with anyone.